"Where do I say which container engine the agents get, and where do I say which servers they go on?" asks a new hire at a drone photography firm, scrolling through the cluster's configuration.

One object answers both halves. Self-hosted Claude Managed Agents on Kubernetes relies on a RuntimeClass to select the runtime for sandbox pods and also the nodes that they run on. The firm's nodes can run neither gVisor nor Kata, the sandboxed runtimes that Anthropic recommends, so it uses `runc`, the standard container runtime.

That takes a RuntimeClass with `handler: runc` and a `scheduling` block that selects nodes labeled `cma.anthropic.com/sandbox-node=true`. Without the block, sandboxes can run beside other workloads. The class is then named in the sandbox values file, `cma-values.yaml`:

```yaml
runtimeClass:
  name: runc
  create: false
```

On Amazon EKS, `create: false` prevents the chart from creating its own class.